A startup's CTO has to choose among several AI vendors and wonders what another company measured when it made that choice. Mintlify, a developer documentation platform, used one metric for each product it was building. For its AI assistant, which answers questions on documentation sites, Mintlify measured resolution rate. For its documentation agent, which generates pull requests when docs drift from code, Mintlify measured merge rate. It evaluated multiple AI providers on these two measures, and according to Anthropic's Mintlify case study, Claude consistently outperformed the alternatives on both. The case study also reported that the deployed assistant, built on Claude Opus 4.5, resolved 67% of documentation queries without human intervention. The CTO should read the comparison as the result of Mintlify's evaluation on its own documentation tasks.